Late on a Friday, Amara finishes configuring her first Zoom chat app and wants to install it on her own account to try it, and to see what its listing looks like.

Both happen on the app's **Local Test** page, according to the team-chat setup guide in the Zoom plugin from the anthropics/knowledge-work-plugins repository. To install it:

1. Click **Add App Now**.
2. Click **Allow** to authorize the app.
3. Zoom redirects her to the OAuth redirect URL, the callback address she entered on the **Basic Info** page, such as `http://YOUR_DEV_HOST:4000/auth/callback` for local development.

To check the listing, she clicks **Preview Your App Listing Page**, which shows how the app appears in the marketplace.